Prompt engineering for Claude starts from a draft, and a developer with nothing written yet can generate one instead of composing it by hand. The tool for this is a notebook that opens in Google Colab at https://colab.research.google.com/github/anthropics/claude-cookbooks/blob/main/misc/metaprompt.ipynb. It is the Claude Cookbook's metaprompt recipe, also called the prompt generator notebook.